Cached schemas on the Claude API are the grammars that the API compiles from JSON schemas when a request uses structured outputs or a tool that sets `strict: true`. The API caches them separately from message content. Because of that separation, they do not receive the same protections for protected health information (PHI, any individually identifiable health information) that prompts and Claude's responses receive under HIPAA readiness. Never include PHI in a JSON schema definition for either feature.